Walt manages a hardware store and is willing to let Claude sort last month's transactions in QuickBooks, but he wants to see each edit before it lands in the books.

Intuit QuickBooks in Claude, the QuickBooks plugin, leaves that choice to him. Walt controls when Claude asks before making changes, and he sets this per tool in his connector settings. Changes are logged. In practice, he asks for a change, reviews what Claude proposes, and picks a response. The options are "Allow once," "Always allow," or "Decline." In Cowork the labels are different: "Allow for this task," "Allow for all tasks," or "Deny."

Since Walt wants to keep reviewing, "Allow once" suits him. Choosing "Always allow" would let Claude make changes without asking him each time.